Agents that no developer created in advance can end up doing work in a Claude Managed Agents (beta) session, by two routes. The main agent may define a helper and delegate to it alongside the agents on its roster. A workflow run, the background execution of an agent-written program, may also define the agents it runs. The first route is governed by `subagents.inline_agents` and the second by `workflows.inline_agents`. Both belong to the `multiagent_20261001` block, which Amazon Bedrock does not accept, and both are `{"type": "enabled"}` unless set otherwise.